**Batched replies and held-back calls in async tools sessions**

Batching, meaning gathering several tool calls and answering them together, is a pitfall for clients of Claude Managed Agents sessions with async tools. Async tools are the create-time option that lets an agent carry on while its calls run. Under it, the server can hold back a call until the client has answered others. A client that waits for a fuller batch may therefore be waiting on a call that its own silence is delaying. Reply to each call without looking out for further ones.